The portfolio-rebalance-review skill in Anthropic's Claude for Financial Advisors plugin places the analytics platform's fund-health flags alongside the holdings they describe, in the drift analysis's Current Allocation section. This applies whether the flag came from Step 2b's fund-health read or from a further read offered in Step 6. Flagged holdings carry a † mark, and one line sits under that part of the analysis: "† flagged by [platform]; not a recommendation".